Someone continuing an older conversation with @Claude after an admin connected Gong should name the service explicitly, asking Claude to use Gong. Starting a new thread avoids that step, since new threads get the connector automatically wherever it is on. This difference between existing and new threads is how Claude Tag handles a freshly added connector like the Gong connector.